# Design note: what a remote machine holds when it hosts Claude Desktop SSH sessions

**Context.** Our team plans a Linux development machine that several engineers will reach through Claude Desktop's SSH sessions, which run Claude Code on the remote machine. Engineers sign in to Desktop with Claude accounts. Three kinds of sensitive material reach that machine.

**The Claude Code sign-in credential.** It is held on the remote machine, where the machine's administrators can read it, as can anyone sharing the user's login. *Decision:* every engineer gets a personal account on the machine, with no shared login.

**Plugins and skills.** Desktop copies most of the user's enabled user-scope plugins, along with most of the plugins and skills enabled on their Claude account, into `~/.claude/remote/plugins/`. Nothing is redacted, so a secret written in one of those files, such as a plugin's `.mcp.json`, arrives with it. *Decision:* engineers check their enabled plugins and skills for embedded secrets before their first connection.

**MCP server values.** For each MCP server in `claude_desktop_config.json`, Desktop sends the server's arguments and its environment variables whose names begin with `MCP_`, exactly as written. *Decision:* secrets stay out of those arguments and variables unless we trust this machine with them.

**Teardown.** When an engineer stops using the machine, and after their Claude Code and `server` helper processes have been ended, we delete `~/.claude/remote/` for that account. The copied plugins sit inside that folder. Claude Code's data in `~/.claude/` is not covered by that deletion, so removing it is listed as its own task.